**Losses that a sandbox API migration can cause**

A lost rollback path and objects that nobody can read or remove are the two harms to plan against when self-hosted Claude Managed Agents sandboxes adopt Agent Sandbox `v1beta1` on GKE. Leaving GKE 1.35 causes the first, since there is no downgrade to it and a rollback to release 0.16.0 or older depends on it. Acting too early causes the second: if the custom resource definitions list `v1beta1` as their only stored version while some object was skipped, that object becomes unreachable after `v1alpha1` disappears. These harms correspond to the warned actions, the cluster upgrade and the `storedVersions` patch.